# The life of a mark on a user profile

On Claude Platform, a *mark* is how a platform declares that an end customer is eligible for Enterprise Frontier Safeguards (EFS). Zero data retention (ZDR) uses the same mark. It passes through four stages.

**1. Grounds.** A platform whose eligibility criteria Anthropic approved in writing starts by testing the customer against them, and keeps a record of the criteria, the date and the result. Passing them, together with a direct agreement with the platform, is enough to mark the customer without consulting Anthropic's eligibility list. A customer who fails is also checked against that list.

**2. Placement.** A new user profile can be marked as it is created. The create request needs the `platform-efs-attestation-2026-11-05` beta and `policy_attestations` (`policyAttestations` in Java and PHP, `PolicyAttestations` in C# and Go), identical for EFS and ZDR. In the SDK and the CLI, this goes through the beta create method, with the beta passed in.

**3. Effect.** Anthropic takes the mark instead of verifying the customer itself. On Claude Platform the platform therefore creates and sends no EFS verification link to that customer, and has no use for a Verification Portal link that the Claude Console might display.

**4. Removal or retention.** For a marked ZDR customer, `programs.efs.status` guides the outcome:

- `rejected`: the mark comes off, ZDR stops, and the customer is served as one without EFS.
- `active` while the `data_retention_exemption` feature remains `inactive` beyond a few minutes: ZDR stops, but the mark stays, because taking it off would end the customer's EFS approval.
- `pending` following `active`: ZDR stops.